An agent that leaves slow tool calls running on the Claude API finds the same set of supporting models on three other platforms. They are Claude Models on Google Cloud (Anthropic managed), Claude Models on Google Cloud (Google managed), and Microsoft Foundry (hosted on Anthropic). Each offers the Messages API's async tools on the Claude API's full list of 14 models, which includes Claude Fable 5.2, Claude Mythos 5.2, Claude Opus 5.6, and Claude Sonnet 5.6. The match applies to the Anthropic-hosted form of Foundry; the Azure-hosted form has a shorter list.